An engineering director wants to see only what her six developers used in Claude Code. Her analyst typed their IDs into a request, got an empty result with no complaint, and concluded that nobody had used it.

The analyst should check the IDs first. In the Claude for Government Analytics API (beta), a misspelled model or member ID returns no rows, not an error.

Three filters narrow the results:

* `products[]`: `desktop` for Claude Desktop, `claude_code` for Claude Code, or `m365` for Claude for Microsoft 365
* `models[]`: up to 100 models, named as in the response
* `actor_ids[]`: up to 100 members, given by the `user_id` in the response

The analyst can run a request with `group_by[]=actor`, copy each developer's `user_id` from the rows, and then send `products[]=claude_code` with `actor_ids[]` repeated once per developer.